**Integrating AI across applications without blurring security boundaries**

Bringing AI capabilities into several applications calls for a way to exchange context while keeping concerns isolated and security boundaries clear. One design for this has three roles: servers that supply context, clients that talk to them, and a host that can run many clients at once. This is the client-host-server architecture of the Model Context Protocol (MCP) in specification version `2026-07-28`. The protocol underneath the exchange between MCP clients and servers is JSON-RPC.